**Q: My understanding is that the enterprise-search `search` skill returns a written answer and not a raw list of hits. Yes? And does the layout vary?**

Yes to both. The `search` skill in Anthropic's enterprise-search plugin has Claude synthesize an answer in one of three formats. Factual or decision queries get a direct answer followed by a "Sources" list. Exploratory queries ("what do we know about X") get a synthesized summary, per-source counts under "Found across", and "Key sources". "Find" queries, where you want one specific thing, use this template:

```
[The thing they're looking for, with direct reference]

Also found:
- [Related items from other sources]
```